While tidying a compose file, a developer at a laundry-pickup service considers shortening the connector's command and dropping its unusual network line. Both settings let Claude reach the pickups MCP server.

In the Docker Compose stack for MCP tunnels on Claude Platform (research preview), these lines of the `cloudflared` service matter:

```yaml
command: tunnel --no-autoupdate run --url http://localhost:8080
environment:
  - TUNNEL_TOKEN
network_mode: "service:mcp-proxy"
```

`network_mode: "service:mcp-proxy"` puts cloudflared in the proxy's network namespace, which is how `localhost:8080` inside the cloudflared container reaches the proxy. The `--url` flag names the forwarding target. It is required in the manual flow, the one without programmatic access, because no ingress rules are pushed there. Remove it and cloudflared has no route for incoming traffic, so each request gets a 503. `TUNNEL_TOKEN` is passed through from the host environment.